Listing forbidden commands leaves a gap: whatever you failed to think of gets through. For that reason, an application that validates commands from the Claude API bash tool (`bash_20250124`) should name what may run and reject the rest, which is an allowlist instead of a blocklist. The contents are up to the application, both for commands such as `ls` or `grep` and for shell operators such as `|` or `&&`.